Catching a failed resume immediately matters for any scheduled Claude Agent SDK agent that is supposed to remember its last pass. The Claude Cookbook's Python repository reviewer gets that visibility by requiring every resumed run to return what the earlier run found as part of its reply. If the session was lost, the echo was lost, or recall hit zero, the log carries a `RESUME-LINK-BROKEN` line for that run. The practice behind this check is echoing the previous run's findings back.